A car dealership's finance chat is about to offer insurance quotes. Claude's request arrives as a tool name plus a set of arguments, and the developer needs to turn that into a Python function call and a readable price.

With client-side tool use in the Claude API, that routing belongs to the application. Anthropic's support chatbot example handles it in one method, which receives the `name` and `input` of Claude's `tool_use` block as `func_name` and `func_params`:

```python
def handle_tool_use(self, func_name, func_params):
    if func_name == "get_quote":
        premium = get_quote(**func_params)
        return f"Quote generated: ${premium:.2f} per month"

    raise Exception("An unexpected tool was used")
```

`get_quote` is the local function that returns a monthly premium in USD, and `**func_params` unpacks the arguments into it. A premium of 100 becomes "Quote generated: $100.00 per month", which goes back to Claude as the tool result. Any other tool name raises the exception.